**Q: Our internal handbooks all follow the same template with clear headers. Should I still use plain fixed-size chunks for retrieval?**

Try section-based chunking instead. It splits a document at its section boundaries, and it gives excellent results in a RAG (Retrieval Augmented Generation) pipeline when documents are structured. For well-structured internal documents like yours, it can provide superior results to other chunking methods, with chunks that follow the document's natural organization. The Claude Academy course "Claude with Amazon Bedrock" shows a Python version, `chunk_by_section(document_text)`, that splits markdown at `##` headers. The advantage depends on the structure really being consistent. For plain text or inconsistently formatted files it won't work reliably, and character-based chunking, which cuts by character count, is the more dependable fallback.